The `compaction` block of Claude API on-demand compaction (beta `compact-2026-09-04`) replaces the summarized messages, and nothing before it is sent once it is adopted. Those messages still matter for verification, however. The kept turns, which follow the block unsummarized, are checked against the summarized messages as they stood when the compaction request was sent. For that reason the messages must not be edited in the interval between sending the compaction request and adopting the block.